**Briefing: changing a tool's definition mid-conversation on the Claude API**

On September 22, 2026, Anthropic announced a beta feature on the Claude API under the title "Change a tool's definition mid-conversation and keep your cache." The change itself fits in one sentence: a mid-conversation system message, meaning a system message that appears partway through a conversation and not only at its start, can now carry a tool's full definition.

**What it allows.** Three kinds of change can be made partway through a conversation without invalidating the prompt cache:

- adding a tool,
- changing a tool's schema,
- moving a server tool to a newer version.

**How the definition travels.** The carrier is a block named `tool_addition`. It sits inside the mid-conversation system message and can hold the complete definition of the tool.

**Who benefits.** Anthropic points to long-running agents. According to the company, because the definition arrives in a `tool_addition` block, such an agent keeps the savings from everything already cached. The tool set can change while the earlier cached content stays valid.

**Status.** As of the September 22, 2026 announcement, the feature is in beta, and it is offered on the Claude API. Developers use it with the `inline-tools-2026-09-15` header. The date in the header's name, 2026-09-15, differs from the announcement date, so the header should be copied exactly as written.